**Keeping the git status snapshot in the Agent SDK**

*I assumed that leaving the system prompt unset in the Agent SDK gives me Claude Code's normal behavior, git context included. Is that so?*

It isn't. With no system prompt set, the Agent SDK uses its own minimal default, and the session begins without the git status snapshot. That snapshot is the current branch, main branch, git `user.name`, `git status` output and recent commits that Claude Code reads when a conversation starts.

Two other configurations drop it as well: a custom system prompt and a custom main-thread agent. In all three cases the snapshot is absent even when the `includeGitInstructions` setting is `true`.

To keep it outside bare mode, use the `claude_code` preset and don't set a custom `agent`.